A developer at a language school is building a Windows bot that joins online lessons and captures the unprocessed audio and video frames. The bot enters the meeting as an ordinary attendee, and she wants to know whether that is enough.

It is not. The Windows reference for the Zoom Meeting SDK, part of the partner-built Zoom plugin in Anthropic's knowledge-work-plugins repository, says that raw data access requires one of four things:

1. Host status
2. Co-host status
3. Recording permission from the host
4. A recording token, `app_privilege_token`

Any single one is sufficient. The teacher hosting the lesson could grant the bot recording permission, or the bot could be a co-host. For the token route, the `JoinParam4WithoutLogin` structure has a `const wchar_t*` field named `app_privilege_token`, described as the app privilege token for raw data.